**Unexpected Haiku usage after enabling risk detection. Related?**

*None of our agents on self-hosted Claude Managed Agents are configured with Haiku, yet calls to it appeared on our bill.*

Very likely, yes. Risk detection, the daily review of agent sessions, performs its reviews as calls to Claude Haiku 5.5. Those calls go through your inference provider, and the checks are billed to your organization.

So the feature carries a cost even though the server is yours: each reviewed session is sent to Claude Haiku 5.5 along with the agent's setup, and findings come back. The risk detection pricing details are the place to look when you estimate the spend.